A game developer writing his first Claude Code mod wants to see which shell command Claude is about to run, but he doesn't know where the command text lives or whether passing it along skips the approval step.

In a `tool.call` hook, the handler that runs when Claude Code is about to use a tool, the event object `e` carries the tool's name in `e.tool`. The tool's arguments are fields directly on `e`: `e.command` for Bash, and `e.file_path` for Edit and Write.

```javascript
on('tool.call', { tool: 'Bash' }, async ($, e, next) => {
  $.ui.log(e.tool + ': ' + e.command)
  return next(e)
})
```

Passing the event on doesn't bypass approval. When the hook calls `next(e)`, Claude Code runs the permission check first and the tool after it. The second argument to `on` is a matcher, which limits this hook to Bash calls.